A privacy program manager is looking at a vendor agreement that sends data along three different routes between countries. He wonders what has to be checked for each route before the lawyers see it.

The dpa-review skill in Anthropic's claude-for-legal repository (privacy-legal plugin) reviews Data Processing Agreements and sets a fixed list for this case. For each origin/destination pair in a cross-border transfer, Claude is told to identify five things:

1. The applicable regime.
2. Whether any adequacy decision is in force.
3. Which transfer mechanism is required or available.
4. Whether a transfer impact assessment or equivalent is required.
5. What supplementary measures may be needed.

With three routes, the five questions are answered three times, once per pair. The skill also has Claude flag uncertainty for attorney verification.